**What does Claude Enterprise add to the Compliance API beyond activity events?**

Four more kinds of data become available on top of the Activity Feed, the organization's record of activity events:

- **Directory:** users, roles, and groups across every linked organization.
- **Settings:** the effective settings in force for each organization.
- **Content:** the underlying chats, files, and projects in claude.ai organizations.
- **Sessions:** those in Cowork, Claude Code, Claude Science, Claude for Microsoft 365, the Claude add-ins for Google Docs, Google Sheets, and Google Slides, Claude in Chrome, Claude Tag, and the new projects experience.

This wider coverage applies to Claude Enterprise organizations. How much of it a given request can reach depends on the credential's type and scopes.